An empty address list means a field technician has nowhere to go. A PHP dispatch system for broadband installers uses Claude to turn call notes into work orders, and its developer wants every order to include at least one site.

The Claude PHP SDK supports this in structured outputs, the feature that makes responses match a schema. Add `minItems` to the `#[Constrained]` attribute, next to `itemClass`, which names the element class:

```php
class Address implements StructuredOutputModel { use StructuredOutputModelTrait; public string $street; }

class WorkOrder implements StructuredOutputModel
{
    use StructuredOutputModelTrait;

    #[Constrained(itemClass: Address::class, minItems: 1)]
    public array $addresses;
}
```

Both arguments are sent in the schema and enforced by the API, so `$addresses` must hold one `Address` object or more. As an API-enforced constraint, `minItems` is limited to the values 0 and 1. It can express "not empty", but a rule such as "at least two sites" falls outside that range.